**Is context injected mid-session used once, or kept?**

It is kept. When an application hands system-level context to a Claude Managed Agents (beta) session partway through, the agent receives it on the accompanying turn and on each turn that follows. For instance, a persona change delivered with the fourth turn still applies on the fifth turn and beyond. This context is privileged and sits at the system level. It travels in a `system.message` event, which requires a model that supports that event.